**Copy the beta list from the refused request**

When building a retry for a Claude refusal, carry over the original beta list instead of rebuilding it for the new model. Fallback credit (beta) redeems the refusal's token only if the betas match. The `fallback-credit` and `server-side-fallback` betas are free to differ: the first request can send `fallback-credit-2026-06-01` and the retry `fallback-credit-2026-07-01`, provided the retry has one of them. A non-exempt beta, a field or a message that changed should be put back, or the added assistant message omitted. The reason reported for such a difference is `body_mismatch`.